**I asked Claude to fix a bug with the text editor tool enabled, and the response had no fix in it, just a request to look at a folder. Did something go wrong?**

That is the normal first move. Once a supported model such as `claude-opus-5-6` has the text editor tool and a prompt that may require examining or modifying files, it assesses what it needs to look at. The Messages API response then contains a `tool_use` content block with the `view` command, which either examines a file's contents or lists a directory's contents. A directory request looks like this:

```json
{
  "type": "tool_use",
  "id": "toolu_02B19r91rw91mr917835mr9",
  "name": "str_replace_based_edit_tool",
  "input": {
    "command": "view",
    "path": "src/"
  }
}
```

List `src/` in your application and return the output. Edits come later, after Claude has examined the files.